A pull request at a wedding-planning software company defines the storage for retained Claude prompts, and the reviewer wants to know which values are permanent before approving it.

In the `main.tf` for Enterprise Frontier Safeguards (EFS) on Claude models on Google Cloud (Google managed), in beta (Preview on Google Cloud), the `buckets` map passed to Anthropic's Terraform module holds one entry per chosen region, a region being a group of endpoints. The US multi-region entry looks like this:

```hcl
buckets = {
  us = {
    name           = "YOUR_BUCKET_US"
    location       = "us-west3"
    endpoint_group = "us"
  }
}
```

The reviewer should look hardest at `name` and `location`. Neither can be changed once the bucket exists, and the name must be globally unique.